To tell code that a developer deliberately left reachable early from code that is reachable early by accident, an auditor needs to know where authentication happens and in what order protocol messages must arrive. In the Claude Security plugin's attack-surface-analysis skill, Claude is directed to recover both the authentication boundary and the protocol state machine from the code, check implemented ordering against required ordering, back each reachability claim with a recorded trace, and rank the results in an inventory that splits intended from unintended cases. These instructions belong to the stage called the Early Reachability Audit.